**Q: I've got the Claude Cookbook research agent working as a one-shot `docker run`. How do I get it running as a server I can keep talking to?**

Use the hybrid setup, tier 1b, in the Claude Cookbook notebook "Hosting your agent" (published May 22, 2026). It wraps the Claude Agent SDK research agent in a long-lived FastAPI server written in Python, which accepts follow-up messages instead of starting a fresh session on every run. Start it with docker-compose:

```bash
cd hosting/docker && docker compose up --build -d
```

That command builds the `research-agent` image and starts a container from it. The agent is then reachable at `http://localhost:8000`. The server has no authentication of its own and trusts whoever calls it, since auth is meant to live in a gateway in front of it.